**Reading the deleted profile's ID from a Claude API delete response**

To learn which user profile a Claude API delete call removed, look at the response from `DELETE /v1/user_profiles/{user_profile_id}`, where the same `uprof_` identifier appears twice:

```json
{
  "id": "uprof_011CZkZCu8hGbp5mYRQgUmz9",
  "type": "user_profile_deleted",
  "user_profile_id": "uprof_011CZkZCu8hGbp5mYRQgUmz9"
}
```

The duplication exists because `id` is deprecated yet always matches its replacement. The field to read on this `DeletedUserProfile` object is `user_profile_id`.